On a signature failure, `axt-verify` shows the 8-hex-digit key hash of each signature on the served checkpoint of the beta Access Transparency transparency log, plus the trusted key that failed. Find the ECDSA key that Anthropic's published key fingerprints list as signing on the run date (on a planned switch date, old or new, whichever the checkpoint names). If the checkpoint has that hash and `axt-verify` trusts a different ECDSA key, install the release carrying the signing key. Any other case, unlisted hashes included, is a security finding. The ML-DSA-65 hash, present from February 5, 2027, explains nothing unless your release has that key built in.